Per-session overrides in Claude Managed Agents (beta) change an agent's configuration for one session while leaving the agent itself unchanged. An agent is the reusable, versioned configuration that sessions reference by ID. Five of its fields can be overridden this way: `model`, `system` (the system prompt), `tools`, `mcp_servers` and `skills`.